**Q: I have feedback about mTLS and certificate handling for MCP connections. Is that the transports people or the security people?**

It's both, working together. In the Model Context Protocol (MCP) project, the Transports Working Group has transport security in scope, meaning the security requirements of bindings and envelopes. Origin validation, TLS, mTLS, and certificate handling are the examples its charter names, and that work is coordinated with the Security IG. A neighboring topic, credential carriage (how a binding carries credentials), is coordinated with a different group, the Auth IG. So mTLS and certificate feedback fits the Transports group with the Security IG involved, while broader security requirements stay with the Security IG.